When 1 of 4 Canva designs in a batch comes back broken, whether from a job error, an expired preview URL or a placeholder, only that one gets regenerated, using the correct `asset_id`. It is then exported and verified again, and the owner sees nothing until all four have permanent, verified previews. A second failure turns into a question for the owner: skip it, swap the template, or try a different photo. Claude takes these instructions from the gotchas file of social-content-engine, a skill in Anthropic's small-business plugin.